Joaquín asks Claude Code to tidy a shell script, and Claude refuses, warning of a suspected prompt injection. He reads the text that the warning names. It isn't from his script, another file, or a web page; it is context that Claude Code adds to the conversation automatically.

In that specific case, the fix is to update Claude Code from the shell and then retry the request:

```text
claude update
```

The advice applies only when the flagged text is Claude Code's own automatically added context, not file or web content.

If the warning comes back after the update, Joaquín should report it, for example with `/feedback` inside Claude Code. He should not paste the flagged content back into the prompt. Before Claude Code v2.1.201, Sonnet 5 refused some requests in the same way.